**Picking up a Cowork session on another device**

A wedding caterer begins a piece of work in Claude Cowork on her kitchen-office laptop in the morning. By noon she is at a venue across town with only her phone, and a client asks about the file she was working on. She wonders whether it is stuck on the laptop.

With Claude Cowork's remote sessions, which Anthropic announced in beta on July 7, 2026, it is not tied to that machine. Both the sessions and their files are saved to the user's Claude account, which is why the user can pick them up on any device.

Cowork runs on web and mobile as well as desktop, so the caterer can use the same Claude account on her phone and continue the morning's session there. The rollout was planned over several weeks, Max plan first.